Four failures look the same in status and type when you read local sessions (those run on users' machines) through the Compliance API. Only these bodies tell them apart:

```text
The local-sessions index is temporarily unavailable. Try again shortly.
Captured content is temporarily unavailable. Try again shortly.
The local-sessions index cannot currently evaluate retention overrides for this page. Try again later.
The tags of one or more sessions can't be read right now. Try again after the number of seconds in the `Retry-After` header.
```

Reading message text is rarely needed with this API, but it is required here because every one of them is a 503 with type `overloaded_error`.